An operations manager at a logistics firm is preparing next quarter's software budget. The company already pays for a Claude Team plan, and one of its engineers has proposed a small internal tool that would call Claude from code to summarize shipping reports. The manager pencils in zero extra cost, reasoning that the company has already bought Claude once.

That line in the budget needs to change. The engineer's tool would use the Claude API (application programming interface, the means by which a program reaches Claude), and use of the Claude API and Claude Console is paid for separately from a subscription. The Team plan is no special case: holders of any paid Claude subscription, whether Pro, Max, Team, or Enterprise, still pay separately for the API and Console.

The manager should therefore plan for two costs, one for the Team subscription and another for the engineer's API and Console use.